Three parts of an always-on agent remain the developer's work on Anthropic's managed option: follow-up timers, which wake the agent again later; the event inbox, which holds events ready to start a run (one period of work); and the outbox, which holds outgoing messages until delivery. The other pieces come built in, namely schedules, memory, permissions, and the session and run. William Hu's guide "Building always-on agents" gives this division for an agent built with Claude Managed Agents.